On Friday, a plant-nursery stock assistant got two edits: a much larger ceiling on reply length, and a hand-written description of a function that Claude can call to check greenhouse inventory. Since then, the Claude API has refused each request with a 400 `invalid_request_error`.

Either edit could be responsible, because both match known parameter-validation errors. A `max_tokens` value that exceeds the model's limit gives a 400. So does a tool definition (the description of the callable function) whose schema is invalid.

The developer can read the `message` field in the error body and then test the edits separately: first lower `max_tokens` to a positive integer within what the model allows, then send the request with and without the new tool. Whichever change clears the error points to the part that needs correcting. Automatic retries should be skipped, as a 400 is not retryable.